**Q: I run a small product blog and we have a launch coming up. A friend told me the Automations.app social plugin for Claude can take something like that and give me a month of posts. Did I hear that right?**

The input side is right, but the length is off. According to its Claude marketplace listing, the Social Media & Scheduling - Automations.app plugin produces two weeks of posts, not a month. It can start from any of three things: a website URL, an article, or a launch. In your case, either one of your blog articles or the upcoming launch fits what the listing describes as a starting point, and the stated result is a two-week run of social media posts.